**Can I ignore the boolean from `errors.As` here?**

*Since the Go SDK has just one error type for the Claude API, I figured I could call `errors.As(err, &apierr)` and go straight to `apierr.StatusCode`. Any risk?*

Yes, because `*anthropic.Error` covers non-2xx responses only. A non-nil `err` from `client.Messages.New` can also be a transport-level error, for example a `*url.Error` wrapping a `*net.OpError`. In that case `errors.As` returns false and `apierr` is never filled in, so there is no status to read. Test the result and give the other path its own branch:

```go
_, err := client.Messages.New(ctx, params)
if err != nil {
    var apierr *anthropic.Error
    if errors.As(err, &apierr) {
        // API error: switch on apierr.StatusCode
    } else {
        // transport-level error (*url.Error wrapping *net.OpError, etc.)
    }
}
```